In its article on the key benefits of agentic coding, Anthropic argues that faster development with autonomous AI agents has a compound effect that transforms project economics. Tasks that seemed too expensive become feasible. Technical debt that would take months to address gets resolved incrementally. Teams can iterate faster, experiment more and respond to user feedback immediately rather than planning sprints around implementation capacity.